**Improving a breakout agent one change at a time**

Making a single change and running again is where most of the time should go when building an agent in Anthropic's Agent SDK workshop. The change happens in `config.py` and can be an added sub-agent, a tweaked prompt or a removed tool category, and the next run shows whether the agent improved or got worse. Before that, learn the scenario and mock data and get a baseline from the starting config. The workshop calls this repeated routine the iteration cycle for breakouts.